**Workload Identity Federation `auth` fields in the Claude apps gateway**

`federation_rule_id`, `organization_id`, and `identity_token_file` form the `auth` block for Workload Identity Federation on a `provider: anthropic` upstream of the Claude apps gateway. The last one is the path to the mounted OIDC JWT. `workspace_id` is required if the rule covers more than one workspace, and `service_account_id` is an optional expected-target check.

```yaml
upstreams:
  - provider: anthropic
    auth:
      federation_rule_id: ${ANTHROPIC_FEDERATION_RULE_ID}
      organization_id: ${ANTHROPIC_ORGANIZATION_ID}
      identity_token_file: /var/run/secrets/anthropic/id-token
      # workspace_id: wrkspc_...       # required if the rule covers >1 workspace
      # service_account_id: svac_...   # optional expected-target check
```